Visitors using a museum's audio-guide app occasionally ask a question and hear silence, yet the logs show HTTP 200. The developer has put off a fix, suspecting preview behavior that only one cloud shows.

The silence matches a classifier refusal. Safety classifiers check requests and responses, and a declined request returns a normal response with `stop_reason` set to `refusal` and no answer or only part of one. In the Messages API this is always on, and its status is Available, not beta, on Amazon Bedrock, Amazon Bedrock (bedrock-runtime), Claude Platform on AWS, Claude Models on Google Cloud (Anthropic managed and Google managed) and Microsoft Foundry (hosted on Anthropic or on Azure).

The covered models differ by platform, so the developer checks the app's model against the list for each cloud, then reads `stop_reason` before passing any content to the speech engine.